Stopping Claude Code users from adding unapproved plugin marketplaces is a policy task, and it calls for a key that only managed settings can hold and that nothing overrides, thanks to its top precedence. That key is `strictKnownMarketplaces`. Getting a missing marketplace registered for a team is a convenience task with a looser key, one that any settings file (user, project, local, or managed) may contain and that higher-precedence settings may override. The looser key is `extraKnownMarketplaces`.